A backend developer expects the shell commands that Claude runs in her coding sessions to stay confined. On her Ubuntu 22.04 machine they seem to run unconfined, and on a teammate's Ubuntu 24.04 machine they fail outright.

The feature involved is the sandbox in Code sessions of Claude Desktop on third-party (3P). On Linux it depends on two system packages that the offline `.deb` doesn't include. She checks for them:

```bash
ls /usr/bin/bwrap /usr/bin/socat
```

If either file is missing, `bubblewrap` and `socat` must be installed. Without them, Code sessions run commands outside the sandbox. An install with `--no-install-recommends` skips these packages.

The teammate has a second suspect. On Ubuntu 24.04 or later, AppArmor can also block the sandbox, and shell commands in Code sessions then fail or run outside it. What to do about AppArmor depends on the Ubuntu version.